Grace runs platform engineering at a logistics company, which has an in-house analysis tool that she wants in the mix when Claude Code works on several tasks at once. Her first idea is to add the tool as one more worker alongside Claude.

Claude Code's parallel approaches don't work that way. In subagents, agent view, agent teams, dynamic workflows, and projects alike, the workers are Claude sessions, so switching from one approach to another won't let a different tool take a worker's place.

The way to involve her tool is to expose it to Claude as an MCP server. MCP is an open standard, and an MCP server is what makes the outside tool available to Claude. The Claude sessions remain the workers, and the analysis tool becomes something Claude can use while it works.